**Two layers, two sets of settings: the Claude API PHP SDK and its HTTP client**

A request from PHP to the Claude API passes through two pieces of software. The SDK's `Anthropic\Client` builds the call, and an HTTP client such as Guzzle carries it over the network. Knowing which layer a setting belongs to explains most of the SDK's timing behavior.

SDK settings are collected in one named argument, `requestOptions:`. The constructor has no `timeout:` or `maxRetries:` argument of its own; both are keys inside `requestOptions:`. The same argument is accepted by `create()` and the other methods when a single request needs different settings.

Time limits are enforced by the lower layer. The SDK accepts a `'timeout'` option but doesn't enforce it, so that key alone changes nothing. The working approach is to build a Guzzle client with its own timeout and hand it over as the `'transporter'`:

```php
use Anthropic\Client;
use GuzzleHttp\Client as GuzzleClient;

$client = new Client(requestOptions: [
    'transporter' => new GuzzleClient(['timeout' => 5.0]),  // seconds
]);
```

Streaming has its own option. On `createStream()`, a per-request timeout is set with `'streamingTransporter' => new GuzzleClient(['timeout' => 5.0, 'stream' => true])`, because `'transporter'` is ignored there. The meaning of the number also narrows: it limits the wait for the response to begin and says nothing about how long the stream may run afterward.

A stream that begins on time and then goes silent needs one more Guzzle option, `'read_timeout'`. When that limit is hit, the error is raised by the HTTP client and not by the SDK, so code that handles only the SDK's exceptions won't catch it.